`loadAllListeners()` is a method of `ListenersManager`, the TypeScript class that manages event-driven listener scripts in the email-agent demo of Anthropic's claude-agent-sdk-demos repository. It first clears whatever listeners are held, then reads the listeners directory and loads each file that passes this check:

```typescript
if (file.endsWith(".ts") && !file.startsWith("_")) {
  await this.loadListener(file);
}
```

The method resolves to an array of the `ListenerConfig` objects that were loaded. A file whose name begins with an underscore is never loaded.